An author who wants the state of a Model Context Protocol (MCP) Specification Enhancement Proposal (SEP) changed asks the sponsor instead of editing the state or the pull request labels directly. When the sponsor cannot write to the branch, the sponsor still makes the change but does so through the author. The state appears in two places: a PR label, which serves for filtering, and the authoritative value inside the SEP file, which is the `Status` field.